In a text adventure game, sessions run for hundreds of turns. To keep the narrator in character and aware of the player's inventory, the developer periodically began Claude's reply with a reminder of both.

Refreshing or injecting context like this is called context hydration, and here it was done with a prefill, a partial assistant message for Claude to continue. Prefill on the last assistant turn returns a 400 error on Claude 4.6 and later models and Claude Mythos Preview.

For very long conversations on these models, the same reminders go into the user turn. The game can add the narrator note and inventory to the player's message.

If the game grows into a more complex agentic system, two other routes are worth considering. It can expose or encourage tools that contain the context, based on heuristics such as the number of turns. It can also hydrate during context compaction.